`connection.md`, titled "WebSockets - Connection Management", is a reference file in the websockets skill of the Zoom plugin. The plugin sits under `partner-built/zoom-plugin` in Anthropic's knowledge-work-plugins GitHub repository, and the file's full path is `partner-built/zoom-plugin/skills/websockets/references/connection.md`. It is a detailed guide to managing WebSocket connections to Zoom. Its JavaScript examples cover generating and refreshing an access token, keeping the connection alive and reconnecting after a drop.